**Troubleshooting: Claude's crisis support banner**

**A banner with helplines or a safety plan tool appeared during my conversation.**
Claude may show this banner when a conversation touches on subjects that may be related to emotional distress, suicidal thoughts, or self-harm. The banner is raised by a separate detection system and not by Claude directly. You can dismiss it if it does not apply to you.

**The banner is gone and I want the resources after all.**
After you see the banner, about two hours pass before it will appear again. The resources remain reachable during that time. A helpline can always be found at claude.findahelpline.com, and a safety plan, which is a short personal guide for getting through hard moments, can be made on Koko's website.

**I am not sure which helpline serves my country.**
People in the United States can reach the 988 Suicide & Crisis Lifeline by call or text. For other countries, claude.findahelpline.com holds a worldwide directory of services maintained by ThroughLine. Immediate physical danger calls for emergency services instead.

**A helpline responder could not help with my Claude account.**
Helpline responders are not Anthropic employees, and they specialize in emotional and mental health support. Koko, which provides the safety plan tool, is not part of Anthropic either. Questions about Claude, your account, technical issues, or billing are outside what either can address. Take those to the right place:

- General help is at the support center, support.claude.com.
- Account questions can start with the help options in your account settings.
- Concerns about a particular reply can be flagged with the thumbs down button, which is available on any Claude response.